The Claude Haiku 5.5 System Card is where Anthropic documents Claude Haiku 5.5 in detail. It names that model only, with no second model in its title. The address is https://www.anthropic.com/document/claude-haiku-5-5-system-card, and the Model cards page of the Claude Platform documentation links to it alongside the cards for other Claude models.